A parser at a crop-advice service for farmers crashes on a Monday morning. It expected an explanation for why Anthropic ended one of its investigation requests and found an empty value. The developer wonders whether the team's answer was lost and starts preparing a second upload.

The empty value doesn't prove a loss. In Enterprise Frontier Safeguards (beta), a closed Safety Case file can have `status.reason` set to `null` even if Anthropic has the team's response. The file alone can't settle the question, and a second upload wouldn't help, because Anthropic ignores a response file written after the Safety Case closes.

On Claude Platform, the way to find out is to read the Safety Case through the Safety Cases API, which always gives a reason. The parser should check for `null` before reading `status.reason.type`, treat `responded` as confirmation, and send the `null` cases to the API lookup.